**Questions and answers about Serval on Claude Marketplace**

**Which everyday requests does Serval say it handles in chat?**
The listing for Serval, a service management platform powered by Claude, names three: password resets, MFA (multi-factor authentication) resets, and access requests. These are resolved where employees work, and Serval says that no human is needed in the queue.

**How does Serval run access changes and the employee lifecycle?**
Just-in-time access, onboarding, and offboarding go through workflows that Serval calls deterministic and auditable. The listing groups these tasks under the heading "Automate access and employee lifecycle."

**Can an existing Anthropic commitment help pay for Serval?**
It can for eligible organizations. Serval is sold through Claude Marketplace, and an eligible buyer may apply a portion of its Anthropic commitment to the purchase.

**What does a customer agree to, and when?**
Purchasing, deploying, accessing, or using Serval means agreeing to comply with the provider's terms of service. The same agreement covers the terms of any applicable open source software licenses that come bundled with the product.

**Has Anthropic guaranteed the claims about chat resets and auditable workflows?**
It has not. The listing assigns responsibility for product descriptions and product content to providers, and it says that Anthropic does not warrant that provider content is accurate, complete, or error-free. Statements about what Serval does in chat or through its workflows are the provider's.